**`fork` has no earlier starting point**

`thread.fork()` copies a message thread in the Claude SDK helper (message threads are a beta, header `message-threads-2026-08-12`), and the copy always begins with the whole conversation. You can't point it at an earlier response. When the goal is to drop later turns, use `thread.params` instead, which holds the helper's fields and conversation. Cut its `messages` back, then start a new thread from the result.